A solo founder runs Claude Code in auto mode and has it hand a cleanup task to a subagent, a helper that does part of the work. Auto mode blocks one of the helper's commands, and he wants a chance to decide about that command himself.

Claude Code 2.1.349 (December 16, 2026) improved auto mode to also ask you about a command it blocked in a subagent. Two conditions shape the behavior. It applies when Claude Code is connected to Anthropic directly, and the question comes once the subagent has finished, not at the moment of the block.

His session connects straight to Anthropic, so he lets the subagent complete its work and then answers the question about the blocked command. He confirms with `claude --version` that he has 2.1.349 or later.